**Application default credentials for Create a Credential on Google Cloud (Anthropic managed)**

Google application default credentials supply the authentication in the Google Cloud (Anthropic managed) example of Create a Credential, the Managed Agents beta call that adds a credential to a vault. The command `gcloud auth application-default print-access-token` prints an access token, and curl passes that token as a bearer value in the `Authorization` header of the POST to `claude.googleapis.com`.

```bash
-H "Authorization: Bearer $(gcloud auth application-default print-access-token)"
```